A cron-scheduled deployment in Claude Managed Agents (beta) can end up archived with no failed run in its history to explain why. One explanation is the removal of its agent. If someone archived the agent, the deployment was archived as part of that very operation. If someone deleted it, archiving waited until the following scheduled trigger found the agent missing. Both cases skip the deployment run record, the entry normally written for each trigger attempt.